Review Replies for Etsy is a plugin in the Claude marketplace, listed at claude.com/marketplace/plugins/review-replies-for-etsy. It helps people who sell on Etsy write replies to their reviews in their own voice. According to the plugin's listing, Claude reads the seller's recent reviews and drafts a polite answer for each one. The listing also says that Claude helps with bad reviews and shows what buyers praise or complain about most.